A build engineer named Dana notices old folders under `.claude/worktrees/` that never go away. One of them, `refactor-db`, holds half-finished edits that a subagent left weeks ago and nobody wants.

These folders are git worktrees, separate checkouts that Claude Code creates. Its periodic sweep, the automatic cleanup, leaves a worktree alone in cases such as changed or untracked files or unpushed commits. Removing a worktree that the sweep keeps is a manual job done with git:

```bash
git worktree remove --force .claude/worktrees/refactor-db
```

Dana needs `--force` because this worktree has uncommitted changes; untracked files call for it too, while a clean worktree needs only `git worktree remove`. If git answers that the worktree is locked, she unlocks it first and then repeats the removal:

```bash
git worktree unlock .claude/worktrees/refactor-db
```

Reusing the name later makes Claude Code overwrite the `worktree-<name>` branch without checking for unmerged commits, so she pushes or merges anything valuable beforehand.